Property managers at a rental company hand long maintenance-planning jobs to an agent built on Managed Agents. One turn comes back refused. The developer remembers that her tenant chat, which uses the Messages API, switches to a backup model on its own, and she expects to reuse that setup.

The tenant chat relies on client-side fallback, a beta SDK middleware that retries a refused request on the next model in a list. It is available only on the Messages API, where it handles calls to the SDK's beta Messages methods, such as `client.beta.messages.create` in Python. It is not available with Managed Agents. The tenant chat can keep the middleware, while the maintenance agent needs separate handling for the refused turn, which the developer has to put in place herself.